Someone who wants to work on Display & Video 360 (DV360) inside Claude, whether creating, managing or reporting, can find a plugin for that purpose in the Claude marketplace on claude.com. Those three activities are the ones its listing names at the start. The plugin comes from Markifact and appears under the title Display & Video 360 by Markifact.